A weekly digest, a watch on a Slack channel, a flag on anything urgent or a page to the right person can each happen without someone mentioning Claude every time. The team gives @Claude the instruction once, and it keeps acting on it now and later, including running routines. These are called standing instructions, a feature of Anthropic's Claude Tag.